**A long-running terminal warns that its program vanished**

Beatriz leaves her home desktop on so she can work on a bakery's ordering site from her tablet. After a newer Claude Code version replaced the old one, that terminal warned: "The program file this Remote Control started from is gone".

The terminal runs `claude remote-control`, the server that Claude Code's Remote Control uses to offer local sessions to claude.ai/code and the Claude mobile app. The warning says the file the server started from is missing and new sessions now run the newer version. They start without a restart. To move the server itself to that version, she stops it and runs `claude remote-control` again.

Network storage is the exception: if Claude Code is installed there, restart the server now and follow the instructions for installing on network storage. Before v2.1.318, new sessions failed even with a newer version installed.